A self-hosted Claude Managed Agents server can authenticate to a model gateway with three kinds of credential. If the gateway takes a single long-lived key, choose `env`. Short-lived tokens call for `oauth_exchange`. For Microsoft Entra ID tokens that are issued to the Azure identity of the server itself, choose `azure`. With `inference.provider: gateway`, one of these values must be set in `inference.credentials.supplier`, whose environment variable is `CMA_INFERENCE__CREDENTIALS__SUPPLIER`.